**`BetaGoogleManagedProjectStorageFailedCheck`**

`BetaGoogleManagedProjectStorageFailedCheck` is an object in the Claude API's beta Data Controls API for Google-managed projects. It describes one check that a storage verification attempt failed. The object relates to the customer-owned storage control, under which a customer's Cloud Storage bucket is set for each region of the project.